Students at a coding bootcamp are writing a museum audio-guide generator that calls Claude from Python. Their instructor wants mistakes in request arguments to show up while they type in VS Code, well before anyone runs the script.

The Anthropic Python SDK is typed on both sides of a call. Nested request parameters, such as each entry in `messages`, are `TypedDict`s, which are dictionaries with declared keys and value types. Responses are Pydantic models. Because of these types, the editor offers auto-complete and documentation for code like this:

```python
from anthropic import Anthropic

client = Anthropic()
message = client.messages.create(
    max_tokens=1024,
    messages=[{"role": "user", "content": "Describe a Roman oil lamp"}],
    model="claude-opus-5-6",
)
```

To have VS Code display type errors as well, each student sets `python.analysis.typeCheckingMode` to `basic`. Bugs then surface earlier, in the editor.